`fallback` blocks in a Claude response, read together with the response's `model` field, reveal the models that ran for a request. They are a debugging aid for client-side fallback, the beta Claude Platform SDK middleware that retries a refused request on fallback models listed by the developer. When it is unclear whether a request moved beyond its first model, inspect both parts of the response.